**Self-hosted compute and `error` results in Claude Approvals**

An organization that requires self-hosted compute will see a Claude Approvals rule condition such as `"repo/change_risk = low"` read `error` instead of an answer from its custom classifier. The cause is the place where the work happens. Claude Approvals (public beta, Team and Enterprise plans) runs a custom classifier, whose name starts with `repo/`, as a Claude Code cloud session on Anthropic's infrastructure, and under a self-hosted requirement the value `error` stands in for that run's answer.